**Channels in Claude Code**

A channel is a role that a Model Context Protocol (MCP) server can take on in Claude Code: the server pushes messages into your session. This lets Claude react to external events while you are away. Telegram messages, Discord chats, and webhook events are examples of what can arrive through a channel.